A platform lead named Hana manages three AWS accounts for a logistics company: one in the standard AWS partition, one in AWS GovCloud (US) and one in AWS China. She wants Claude in Slack to reach resources without stored keys and is deciding where to start.

Claude Tag's AWS role connection, in which Claude signs in to an IAM role with a short-lived identity token, is available for only one of the three. The account must be in the standard AWS partition. Roles in AWS GovCloud (US) and AWS China can't be connected.

Hana should also check her rights in the standard account before beginning. The setup requires being able to create two things there: an IAM identity provider and an IAM role. If a colleague manages that account, she can give that person the console values and the trust policy.